Anthropic's guide "How to prepare for AI-driven code modernization projects" names five codebase and CI/CD prerequisites: a dependency map grounded in build and compile logs, import analysis, or runtime traces; planned treatment of dependencies or packages; a compatibility check ready to add to CI/CD, if needed; an agreed code-freeze policy, if modernizing in place; and a communication plan for active developers. It calls the code modernization plugin's `map` command a good starting point for the dependency map, while warning that more extensive upfront work may be needed depending on the codebase's size and age.